**Configuring a JWT verifier's allowed algorithm for Claude sign-in**

When filling in the allowed algorithm for ID token verification, look at the app's setting in the Claude Console rather than at the discovery document, which names two options. Signing in with Claude (beta) expects a single accepted algorithm except while a switch is under way. If the app was moved to RS256, that is the value to allow. An app that was never switched should allow ES256.